`otlpAttrMaxChars`, labeled "Telemetry attribute length limit", caps how many characters of captured telemetry content, such as a raw API body, Claude Desktop on 3P (third-party deployments) includes. It is an integer from 256 to 15,000,000 and has existed since version 2.31226.0. Left unset, the limit is 61,440 characters in tasks and Code sessions. In those tasks and sessions the cap covers model responses, tool content and raw API bodies, while user prompts are exempt.